**Repeating `values.create` for a project tag value**

The Python SDK method `client.beta.organization.apps.project_tag_keys.values.create`, part of the beta Admin API for Claude Enterprise project tags, adds a value to the list kept by a tag key (a reporting category such as `cost_code`). The request is safe to repeat: when the value is already on the list, the API returns it unchanged. Look at `archived_at` in the response. A timestamp there means that the value is archived.

```python
client = anthropic.Anthropic()

tag_value = client.beta.organization.apps.project_tag_keys.values.create(
    "tkey_011CApj74oBi3YEPAowfXi4W",
    value="CC-4410",
)
```